The Kubernetes Operations skill, an example from the enterprise-devops sample plugin in plugin-dev's advanced plugin example (anthropics/claude-plugins-official), sends readers to files bundled with it. In-depth material lives in `references/deployment-patterns.md`, `references/troubleshooting.md` and `references/security.md`. Copy-paste manifests live in `examples/basic-deployment.yaml`, `examples/stateful-set.yaml` and `examples/ingress-config.yaml`. For checking a manifest, it runs a bundled script through `${CLAUDE_PLUGIN_ROOT}`, the variable used for portable path references in Claude Code plugins:

```bash
bash ${CLAUDE_PLUGIN_ROOT}/skills/kubernetes-ops/scripts/validate-manifest.sh deployment.yaml
```